`MailboxSettings.ReadWrite` is required by six write tools in Claude's Microsoft 365 connector for work or school accounts. Three manage the master list of Outlook categories: `outlook_create_label` creates a category, `outlook_update_label` renames or recolors one, and `outlook_delete_label` removes one. `outlook_set_vacation` sets the automatic-reply (out-of-office) message. The last two handle inbox rules, with `outlook_create_filter` creating a rule and `outlook_delete_filter` deleting one. The connector exposes these tools when the organization enables write tools.